**Does Claude's call still go out if my MCP App view isn't loaded?**

*I assumed that once Claude knows about my view's tools, it can call them at any later point in the conversation.*

That assumption doesn't hold. A view is one rendered instance of your MCP App's UI in Claude, and an app tool is a tool registered in that view's script. For Claude's call to reach an app tool, the view has to be loaded in the Claude page that the user has open. When it isn't, the call is not sent, so your tool doesn't run. Claude receives an error result stating that the view isn't loaded. If Claude isn't calling your tools, check this along with whether the view comes from a remote connector.